Anthropic's financial services plugins add two things to Claude: finance skills and connectors for data providers. The providers named as examples in Anthropic's guide "The AI investment firm" are FactSet, S&P Global, LSEG, Morningstar, PitchBook, and Moody's. One condition applies to these connectors, which is that each provider may require its own subscription.